# Who adds the beta header when fetching a project tag key

Whether you add a beta header yourself depends on how you call the Claude API. With an SDK or the `ant` CLI, the header is sent for you when you retrieve a project tag key. With a raw HTTP client such as curl, you write it into each request, because Get Project Tag Key (`GET /v1/organizations/apps/project_tag_keys/{project_tag_key_id}`) requires it every time. The header in question is:

```
anthropic-beta: ce-project-tags-2026-10-09
```

This beta covers eligible Claude Enterprise organizations, and leaving the header off results in `404`.